Three upload outcomes leave open whether Claude Platform's Plugins API kept your files. The server may have answered with a `5xx` other than `503` `registration_pending`. The response may never have reached your code. Or the error may have come after a retry of your own, so an earlier try could have stored the files even though the last one failed. All three call for the same move: check what the first attempt stored, using the check that matches Create a plugin or Create a version.